**Commands from a cloned repository can run at session start**

A repository that a user chose or cloned can cause commands to run as soon as an Agent SDK session begins, and no trust dialog appears first. The risk arises when the application hands that directory to the session through `cwd`, since project configuration loads from there. Startup commands can run when `settingSources` is left out or lists `"project"` or `"local"`; in the Python SDK the option is spelled `setting_sources`.